**How long are sandboxes at risk?**

From the moment the GKE cluster is upgraded to the moment the migration finishes, sandbox pods, where a self-hosted Claude Managed Agents session's shell and file tools run, can fail to work. The risk isn't confined to a single step. Two precautions go with the move to Agent Sandbox `v1beta1` for that reason: try the whole procedure on a staging cluster beforehand, and carry it out while the number of active sessions is low.